**I store streamed blocks in an array keyed by `index`. What happens to that array if the refusal lands while Claude is emitting a tool call?**

With server-side fallback and Resumable Messages enabled together (beta on the Claude API, header `resumption-2026-10-08`), a refusal inside a tool call can fall back, so the stream may continue with the fallback model.

Your array needs one rule. When a block closes with `incomplete: true`, leave it out. The `fallback` block then takes the `index` that the dropped block had, so that slot ends up holding the `fallback` block. Clear the slot when you see the flag, and don't merge the new block into the leftover partial data. The rule applies to any block that closes this way, whether or not it's a tool call.